`scopeId` in Java, `scopeID` in PHP and `ScopeID` in C# and Go are SDK spellings of `scope_id`, a parameter of the Files API list operation. Setting it to the ID of a Claude Managed Agents (beta) session narrows the list to files that session produced, and each file is then downloaded by its ID. The filter requires the `managed-agents-2026-04-01` beta header on the list request. For that reason, Anthropic's SDK and CLI examples issue the list call through the `beta` namespace and pass the header explicitly, as in this Python line:

```python
files = client.beta.files.list(scope_id=session.id, betas=["managed-agents-2026-04-01"])
```